# Questions from a new user of Link in Claude Duet

**I searched the connectors directory for Link and found nothing. Where is it?**
Link, Stripe's digital wallet, is built into Claude Duet, so the directory doesn't list it. Select your avatar in Claude Duet, select the option to connect payments, and choose Link. Then sign in to your Link account and approve access. Link is offered only in Claude Duet, a research preview for Pro and Max plans in the US, and it needs a US payment method.

**I already use the Stripe connector. Does that cover it?**
No. The Stripe connector lets Claude work in your Stripe account, for example to check for unpaid invoices. Link pays for purchases. You connect the two separately, and either one works without the other.

**What does a purchase look like from my side?**
You ask for what you need, such as "Reorder ink for the office printer." Claude Duet finds the item and asks you to approve the purchase. Using the Link mobile app or app.link.com, you create or sign in to your Link account and approve the Spend Request, Link's request for your approval of the payment. Claude Duet then pays with a one-time card.

**What if Claude Duet buys two packs when I asked for one?**
Contact Anthropic's Support team. They are the contact whenever Claude Duet selects a different quantity, product, store, or option than you requested, or when Claude Duet itself doesn't work correctly. You can also describe what happened directly in the chat, and Claude Duet will pass your report to the team.